**Installing Claude Code without edits to shell startup files**

Devon keeps his `~/.bashrc` in a Git repository that he syncs across five machines. After installing tools, he usually runs a diff and reverts whatever lines the installer appended. He wants to avoid that cleanup when he installs Claude Code.

The Claude Code installer and the `claude install` command add `~/.local/share/claude/bin` to `PATH` in shell startup files, or to the user `PATH` on Windows. Setting `CLAUDE_CODE_INSTALL_SKIP_PATH` to `1` stops that step. Timing matters: the variable has to be set in the shell before the install runs.

```bash
export CLAUDE_CODE_INSTALL_SKIP_PATH="1"
claude install
```

The same `export` line goes before the installer on a new machine. In Windows PowerShell, the assignment is `$env:CLAUDE_CODE_INSTALL_SKIP_PATH = "1"`. The variable requires Claude Code v2.1.361 or later.